**The `read:claude_tag` and `write:claude_tag` scopes in Terraform**

`read:claude_tag` and `write:claude_tag` are the scopes that an Enterprise Admin API key carries when Anthropic's Terraform provider manages Claude Tag, which covers Claude's settings in Slack. The key needs `read:claude_tag`, and it additionally needs `write:claude_tag` to apply changes. The provider takes the key from the `ANTHROPIC_API_KEY` environment variable. The Claude Tag API prerequisites must be met as well. That API is a beta for Claude Enterprise organizations only.